Building a complete application autonomously over multiple sessions can be organized as a two-agent pattern, with one agent that initializes the project and a second agent that does the coding. Anthropic shows this arrangement with the Claude Agent SDK in a minimal harness for long-running autonomous coding. The harness is called the Autonomous Coding Agent Demo, and it lives under `autonomous-coding` in the claude-quickstarts GitHub repository.